**The AWS package in Anthropic's TypeScript SDK: versions 0.2.0 and 0.3.0**

The AWS SDK package lives at `packages/aws-sdk` in Anthropic's TypeScript SDK repository, `anthropic-sdk-typescript`. Two early releases set it up. Version 0.2.0, released on 2026-04-01, prepared the AWS package. Version 0.3.0 followed on 2026-05-11 and added an AWS client for Claude Platform on AWS. The client was therefore a feature of 0.3.0, while 0.2.0 was the preparatory release.